`cowork_live_artifacts_enabled` reports whether members can use and share Live Artifacts, which are pages that Cowork saves on a member's computer. Its admin setting is "Live Artifacts in Cowork". `cowork_otlp_export_configured` reports whether an OpenTelemetry endpoint is set for Cowork monitoring. Both are Boolean effective settings that the Compliance API returns from `GET /v1/compliance/organizations/{organization_id}/settings`.